**Moving user-management code from Claude Console to Claude Enterprise**

No separate API has to be learned for the move. The `/v1/organizations/` member and invite endpoints that a Claude Console organization calls are the very ones a Claude Enterprise organization calls, although an Enterprise Admin API key is needed and Enterprise organization roles apply. What the Enterprise side adds is access to groups and read-only custom roles, neither of which Console organizations have. All of these endpoints are parts of the single Admin API.